`caption-enable`, `caption-language-lock` and `caption-host-disable` are caption events in the Zoom Video SDK for Web that pass a plain boolean to the handler instead of a payload object. As documented in the partner-built Zoom plugin for Claude, `caption-enable` passes `isEnabled` when captions are enabled or disabled, `caption-language-lock` passes `isLocked` when the language is locked or unlocked, and `caption-host-disable` passes `isDisabled` when the host disables captions.

```typescript
client.on('caption-enable', (isEnabled: boolean) => {});
client.on('caption-language-lock', (isLocked: boolean) => {});
client.on('caption-host-disable', (isDisabled: boolean) => {});
```